Several tool round trips can fall inside a single assistant turn on the Claude API, because a user message holding only `tool_result` blocks continues the turn underway. Every other user message opens a fresh turn. Turns lacking any thinking still use up a slot, as does the unfinished one. These rules define how N is counted in `{type: "thinking_turns", value: N}`, the `keep` value of `clear_thinking_20251015` in the context editing beta `context-management-2025-06-27`.